**Can I pick which model makes the auto mode safety decisions in Claude Code?**

Partly. Claude Code 2.1.302 (October 16, 2026) added the `CLAUDE_CODE_AUTO_MODE_MODEL` environment variable, which chooses the model used by the client-side auto mode classifier. The classifier is the component that checks tool calls when a session runs in auto mode.

The variable applies to the client-side classifier alone. It does not change the model for server-side auto mode, so setting it won't swap the model in a session that uses the server-side classifier. Run `claude --version` to confirm that you have 2.1.302 or later before relying on it.